**Q: We already have a Managed Agents agent on Amazon Bedrock that was made outside Terraform. How do I bring it under Terraform instead of creating a new one?**

Import it. The Anthropic Terraform provider's `anthropic_beta_bedrock_agent` resource supports import, and the `terraform import` command can be used with the agent's ID:

```shell
terraform import anthropic_beta_bedrock_agent.example_beta_bedrock_agent '<agent_id>'
```

The first argument is the resource address, made of the type `anthropic_beta_bedrock_agent` and the name given to the resource in the configuration, here `example_beta_bedrock_agent`. The second argument is the existing agent's ID, which replaces the `<agent_id>` placeholder. When you write the resource block, note that `execution_identity`, `model` and `name` are required, and that changing `execution_identity` destroys and re-creates the resource.